Search call, results, finished answer: all three reached the client in a single streamed response when Claude Opus 5.6 looked up New York City weather through the Claude Messages API in Anthropic's example. Only one `message_start` and one `message_stop` event appeared. A comparable stream on Claude Opus 5 with a developer-defined `get_weather` tool closed after the call and reported `"tool_use"` as its stop reason. The web search stream's `message_delta` event gave a different `stop_reason`, namely `"end_turn"`.